**`"required"` and named functions as `tool_choice` values for Claude**

`"required"` and a named function are the two `tool_choice` settings that force a tool call. Through the Claude API's OpenAI SDK compatibility layer, which lets an official OpenAI SDK call Claude, some models answer either setting with a 400 error. The restriction does not apply to every model. Where it does apply, use `"auto"` as the `tool_choice` value instead.